Selecting entries by kind is supported in the Claude Compliance API's Activity Feed. Each kind of activity is identified by a string, for example `claude_chat_created`. To filter a request to `GET /v1/compliance/activities` on one of these strings, pass it as a value of the feed's filter, whose exact name, square brackets included, is `activity_types[]`.